Anthropic's Security Engineering team changed its development workflow with Claude Code, according to an article Anthropic published on July 24, 2025. The old pattern was "design doc → janky code → refactor → give up on tests". In the new one, the team asked Claude for pseudocode, guided it through test-driven development, and checked in periodically. Anthropic said the result was more reliable, testable code.